The `review-cases/` prefix of an Amazon S3 Case bucket receives each new Safety Case, Anthropic's request to investigate messages under Enterprise Frontier Safeguards (beta), as `review-cases/<id>.json`. The `<id>` part starts with `rvc_`. It also names your response file in `review-responses/`, and the Safety Cases API uses it too. Because Anthropic updates the case file in place, don't move or edit it, and don't delete it while `status.type` is `open`. Without a valid file to find, Anthropic doesn't write a closed one.